`inference.headers` holds custom headers in self-hosted Claude Managed Agents, and release 0.20.0 treats its names differently from 0.18.0. The 0.20.0 server reads an underscore in a name as a hyphen, and it doesn't start if a name is reserved or repeated. For example, `x_api_key` becomes the reserved `x-api-key`, so delete that entry. If two names differ only by `_` and `-`, they count as a repeat, and you should keep just one of them.